A manufacturing firm's internal dashboard has a column for who signed off on each accepted security risk, and every cell is empty. The dashboard calls the Compliance API's Security posture results endpoint, `GET /v1/compliance/organizations/{organization_id}/security_posture`, with a Compliance Access Key that holds only `read:compliance_org_data`. That scope is enough to read the results, but `attested_by`, the object identifying the person who made an attestation, stays `null`.

Two kinds of key get the field filled: one holding `read:compliance_user_data` together with `read:compliance_org_data`, or one holding `read:org_audit`. Swapping to a key with only `read:compliance_user_data` makes things worse, since that request returns a 403. Even with the right scopes, the dashboard should handle `null`. The field is also empty when the person's account has been deleted or is being deleted, or when the endpoint does not return who attested for the organization.